Lena, a junior developer at a bike-sharing company, is building a report on Claude's setup in each Slack channel. Several options in the reference have a heading with nothing beneath it, and she wonders which inner values she can put in her columns.

For six of those options there is no documented field to read. In the documented schema of the Anthropic Terraform provider's `anthropic_beta_claude_tag_slack_channel` data source for Claude Tag, `sources` names the settings level each value comes from. The `default` and `slack_default` levels under `sources.enabled` and `sources.environment_id` list no nested fields. The four options of `settings.reply_mode`, which describes how Claude takes part in the channel, also list none: `always_awake`, `automatic`, `mention_only` and `thread`. By contrast, the `slack_channel` level does list a field, `slack_channel_id`, starting with `slch_`, so Lena can give that level an identifier column.